**Getting pull request events to an agent through a forward proxy**

An agent can react to new pull requests in `acme/webapp` by way of a forward proxy that buffers events and serves them to the client over poll or push. The proxy receives POSTs from the GitHub MCP server, each carrying a Standard Webhooks signature and this shape:

```
{eventId, name, timestamp, data, cursor}
```

The client SDK arranges this by naming `pull_request.opened`, passing `arguments: {repo: "acme/webapp"}` and setting `delivery: {mode: "webhook", url, secret: "whsec_..."}`. It gets back `{id, refreshBefore, cursor, truncated}` from the call, `events/subscribe`, in the example of MCP SEP-3415 (Events extension, created 2026-10-05).